Opening each old chat, task, and scheduled task and selecting Claude Sonnet 5.5 by hand is what Anthropic recommends to Free, Pro, Max, and Ultra users of Claude. The reason is that automatic switching doesn't cover everything. Since December 8, 2026, continuing a conversation that used Claude Sonnet 4.6 moves it to Sonnet 5.5 or to the user's default model, but not every chat, task, or scheduled task makes that move on its own.